Domain knowledge about vendors, processes, change, risk, compliance and resources is applied by Claude automatically, when relevant, through six skills: `vendor-management`, `process-optimization`, `change-management`, `risk-assessment`, `compliance-tracking` and `resource-planning`. All six ship in one package for business operations teams, designed primarily for Cowork and also working in Claude Code. That package is Anthropic's Operations plugin, published in the GitHub repository anthropics/knowledge-work-plugins.